**trial_checklist_condense outputs: what are they?**

There are four. In the Clinical Trial Forecast skill from the anthropics/life-sciences repository, the `trial_checklist_condense` prompt has Claude condense one trial's item-level analysis and produce:

- `analysis_markdown`, the trial's analysis document, limited to 2,500 words.
- `card_markdown`, the trial card, limited to 250 words.
- `key_facts`, a list.
- `gaps`, a list.

The prompt describes the two Markdown texts in detail and then requests both lists in its final line: "Also return `key_facts` (list) and `gaps` (list)." All four are built from the trial's item files and its registry summary.